After a release, a front-end engineer named Idris hears that the company's dashboard feels sluggish and sometimes breaks. He wants an ongoing view of page performance and failures, drawn from the data his team keeps in OpenReplay.

He can build that view with the OpenReplay plugin from the Claude Marketplace. The listing says users can build interactive cards that monitor web vitals (measures of how well pages perform), errors, and slow queries. Those three cover both complaints Idris received, the slowness and the breakage. The same cards feature also serves to track trends, explore web analytics, map user journeys, and catch drop-offs with funnels.

Idris opens claude.com/marketplace/plugins/openreplay, selects "Add to Claude," and builds cards for web vitals, errors, and slow queries. He adds a trend card as well, so he can follow how the numbers move over time.